**Q: Quick check on the Claude API's beta Google-managed data controls: a bucket reference takes the Google Cloud project number as a string, not an integer?**

Correct. A `BetaGoogleManagedBucketReference` names a Cloud Storage bucket by the project that holds it and by the bucket's own name, and both of its fields are strings. `bucket_name` is the bucket's Cloud Storage name. `project_number` is the number of the Google Cloud project that holds the bucket, written in decimal. With example values, a reference looks like this:

```json
{
  "bucket_name": "my-bucket",
  "project_number": "123456789012"
}
```

The object belongs to the beta API that manages a user profile's keys and buckets for Claude on Google Cloud's Agent Platform.